**Try again didn't help. Still "Couldn't verify access" while linking in the Verification Portal, and I closed the setup steps. Next move?**

Read what's under the message. Anthropic's Verification Portal lists the likely causes there, and those are the first things to work through once waiting a minute and clicking **Try again** has failed. To get the setup steps back on screen, click **Back to instructions**.

Cloud-specific checks come after that, only when none of the listed causes fits. For an AWS account, ask your AWS admins whether a resource control policy stops principals outside your AWS organization from assuming roles. For an Azure subscription, find out whether someone gave Anthropic's app the Reader role in another way, such as in the Azure portal.